**The `notifications/claude/channel` notification in Claude Code**

`notifications/claude/channel` is the notification that a Claude Code channel server emits to push an event into a session. A channel is an MCP server that brings outside events to Claude. The feature is in research preview, and Team and Enterprise organizations must explicitly enable it. The notification carries two params. The first, `content`, is a string holding the event body. The second, `meta`, is optional and has the type `Record<string, string>`, so its keys and its values are all strings.

```ts
// TypeScript: params of the notification
params: {
  content: 'build failed on main: https://ci.example.com/run/1234',
  meta: { severity: 'high' },
}
```